**I usually keep three terminal tabs going with Claude Code on different tasks. What's the Slack version of that? Should I just pile the requests into one thread?**

Use separate threads. In Claude Tag, each Slack thread is its own session with its own sandbox, so a thread plays the role that a terminal tab plays with Claude Code. To run three tasks in parallel, start three threads and tag `@Claude` with one task in each. Posting them all in a single thread won't give you three sessions, because every reply in a thread continues the one session that is attached to it.